**Tool calls that paused before you reconnected to a Managed Agents session**

Suppose a Claude Managed Agents tool call paused for approval while your Ruby client was disconnected. The reopened stream delivers only what happens after it opens, so look for that call in the past events from `client.beta.sessions.events.list(session.id)`. An `ask` there with no confirmation and no result is still outstanding. Reply to it just as you would to a call that pauses live, by sending a `user.tool_confirmation` with `send_`.